Payroll-prep, a skill in Anthropic's Small Business plugin, treats paid time off (PTO) and holidays differently in its overtime rules. For PTO taken in an overtime week, the rules say it usually does not count toward overtime hours, and this assumption must be stated to the owner. For holiday premium pay there is no default at all: it applies only if the owner has a stated policy, and it is never assumed.